# How to build a usage table on the Analytics Breakdown tab

Organization owners in the Claude government organization admin portal can build a usage report for dates of their own choosing on the **Breakdown** tab of the **Analytics** page. The tab is in beta and appears beside **Overview**. It reports usage and estimated spend, organized by member, by product, or by model. Estimated spend includes input that was stored or reused through prompt caching.

**Steps**

1. In the organization admin portal, go to **Usage > Analytics**.
2. Select **Breakdown**.
3. Fill in **First day** and **Last day**. The range between them can cover at most 31 days.
4. Set **Group by**. To see people, for example, choose **Member**.
5. Set **Each row covers** and **Sort by**.
6. Click **Apply**.

**Saving the result**

Once the table shows what you need, click **Download CSV**. The file holds the table, with a ceiling of 50,000 rows. This control belongs to the **Breakdown** tab. The rest of the **Analytics** page has a separate **Download** menu, which follows the view and time window selected there.

**Covering a longer period**

Because one range cannot exceed 31 days, a report on two months takes more than one pass. Set the first range, apply it, and download the table. Then move **First day** and **Last day** forward and repeat with the same **Group by**, **Each row covers**, and **Sort by** settings so that the files line up.